**Format and scope of the refusals and fallback examples**

Claude Platform's set of refusals and fallback examples shows refusal handling and fallback in use. The format is a sample followed by its result. The scope covers four situations:

- Retrying a refused request on another model from the developer's own code
- Streaming a response with server-side fallback
- Recovering from a rejected fallback credit retry
- Retrying refused batch requests in a second batch

A cookbook guide, "Classifier fallback and billing for Claude Fable 5," is listed with them.